To decide which MCP servers users may add to Claude Code, an administrator writes a list of permitted servers, and whatever matches no entry gets blocked. The block reaches servers that come from plugins and those supplied on the command line with `--mcp-config`. Certain servers are exempt from the check, such as `managedMcpServers` entries. The setting that holds this list is `allowedMcpServers`.